`POST /api/v2/footer-comments` creates a Confluence footer comment, meaning a comment in the page-level thread at the bottom. The confluence-api skill in Anthropic's claude-tag-plugins repository documents a request with a `body` and exactly one parent field, chosen from `pageId`, `blogPostId`, `parentCommentId`, `attachmentId` and `customContentId`. An update carries a version number equal to the version you read plus one, and the `children` endpoint returns the replies in the thread.

```
POST /api/v2/footer-comments
{"pageId"|"blogPostId"|"parentCommentId"|"attachmentId"|"customContentId","body":{...}}

PUT /api/v2/footer-comments/{id}
{"version":{"number":<version you read + 1>},"body":{...}}

GET /api/v2/footer-comments/{id}/children
```